Speaker view is what a full-page meeting uses by default in Client View of the Zoom Meeting SDK for Web. An app that prefers another layout can replace `'speaker'` with `'gallery'` or `'multiSpeaker'`. Sharing has two possible modes, `'both'`, which is the default, and `'fit'`. These choices are made when calling `ZoomMtg.init()`, through the options `defaultView` and `sharingMode` respectively.